One application may need to finish long responses across several requests on both AWS and Azure with the same model. Six models are listed for that Messages API beta, Resumable Messages, on Microsoft Foundry (hosted on Azure), Claude Platform on AWS, Amazon Bedrock and Amazon Bedrock (bedrock-runtime) alike. Three are Opus models (Claude Opus 5.5, 5 and 4.8), two are Sonnet models (Claude Sonnet 5.5 and 5), and the last is Claude Haiku 5.5. InvokeModel is the only route on bedrock-runtime, and AWS GovCloud is excluded on both Bedrock offerings.